Andre writes a small newsletter for a local investors' meetup, and he won't repeat advice unless he has read the discussion it came from. When he researches a topic in Claude, he needs a path back to the original conversation.

Search results in the BiggerPockets plugin for Claude are designed for this. They combine two kinds of matches: semantic matches, based on meaning, and keyword matches, based on the words used. Every result carries four labels: its source, title, link, and relevance score. Those labels let Andre follow any answer back to the original thread, so he can open the link and read it in context before citing it.

The search covers BiggerPockets' forum discussions and blog articles and accepts natural language. It is available to all members once they sign in with a BiggerPockets account.